# Design Note: Production Setup for a C# MCP Server with Introspection

**Context.** This Model Context Protocol (MCP) server began as the authorization tutorial's C# example (protocol revision 2026-07-28). It now runs behind a TLS-terminating load balancer on another machine, and its authorization server issues opaque tokens.

**URL and network settings.**

```csharp
var mcpServerUrl = "https://mcp.example.com/mcp";
string[] allowedOrigins = ["https://app.example.com"];
var allowedHosts = "mcp.example.com";
// ...
app.Run("http://0.0.0.0:3000");
```

`mcpServerUrl` is the exact `https` URL that clients use, because it serves as both the expected token audience and the `resource` in the Protected Resource Metadata document. (A TypeScript server has one more concern: `new URL()` adds a trailing slash to a URL with no path, and `aud` must then include it.) `app.Run` receives the address to listen on. Origin entries carry their scheme, while host entries have neither scheme nor port.

**Token handler.** An ASP.NET Core library from the authorization server would replace `AddJwtBearer` if one existed. None does, and introspection is supported, so the design uses `AddOAuth2Introspection` from `Duende.AspNetCore.Authentication.OAuth2Introspection`, with three additions:

- `OnTokenValidated` checks `aud`, which the handler leaves unvalidated.
- `OnAuthenticationFailed` inspects `context.Error` and throws for anything other than an inactive token. The client then sees a `500`; the handler alone would answer `401` in both cases.
- An `IAuthorizationMiddlewareResultHandler` writes the `401` and `403` challenges. The handler offers no `OnChallenge` or `OnForbidden` event, and it sends its `401` without `WWW-Authenticate`.

**Cache.** Introspection results are cached. Tokens in the cache are encrypted, and every entry is deleted by the time its token expires.